Every machine in a busy lab writes its results in its own kind of file, and the data engineer there is tired of handling each one differently. He wants the outputs in one shared format and needs to know whether a tool covers a wide range of equipment.

The Bio Research plugin for Claude converts lab instrument output files to Allotrope Simple Model format. The conversion supports 40+ instrument types, so files from many different machines can end up in the same target format. The input is the output file that an instrument produces, and the result is that data in Allotrope Simple Model format. Bio Research groups this conversion with its capabilities for translational work, alongside generating clinical trial protocols and applying a research problem selection framework.